**Q: A colleague told me the Zoom Video SDK for Web exposes audio jitter through a statistics event. Is that true?**

Your colleague is right. The event is `audio-statistic-data-change`, and its payload provides `data` and `type`. The `data` object includes `jitter` along with `bitrate` and `avg_loss`. That last field is packet loss, and the event-handling example in the Zoom plugin for Claude logs it under the label `packetLoss`. Video figures come from a separate event, `video-statistic-data-change`. Here is the audio listener:

```javascript
client.on('audio-statistic-data-change', (payload) => {
  const { data, type } = payload;
  console.log('Audio stats:', {
    bitrate: data.bitrate,
    packetLoss: data.avg_loss,
    jitter: data.jitter,
  });
});
```